**Decision guide: which LlamaIndex piece fits your image task with Claude?**

Ravi Theja's Claude Cookbook notebook "Multi-modal", dated March 8, 2024, demonstrates image understanding and reasoning in Python with `AnthropicMultiModal`, LlamaIndex's Anthropic MultiModal LLM class. It handles three jobs: describing images stored locally, describing images found at URLs, and pulling structured output from an image. Two questions select the right tools, using the imports as they appeared in that notebook.

**Where is the picture?**

If it is a file on disk, read it with `SimpleDirectoryReader`:

```python
from llama_index.core import SimpleDirectoryReader

image_documents = SimpleDirectoryReader(input_files=["prometheus_paper_card.png"]).load_data()
```

If it is hosted on the web, pass a list of addresses to `load_image_urls`:

```python
from llama_index.core.multi_modal_llms.generic_utils import load_image_urls

image_url_documents = load_image_urls(image_urls)
```

Both loaders produce image documents, the loaded form that `AnthropicMultiModal` accepts. The choice affects loading and nothing else, because `AnthropicMultiModal.complete` takes either result through its `image_documents` parameter.

**What shape should the answer have?**

For a free-text answer such as alternative text, call `complete` with a `prompt` and the image documents. For named, typed fields, use LlamaIndex's multi-modal Pydantic program, which works together with an `AnthropicMultiModal` instance:

```python
from llama_index.core.program import MultiModalLLMCompletionProgram
```

| Need | Loader in the notebook | What produces the answer |
|---|---|---|
| Describe a local file | `SimpleDirectoryReader` | `AnthropicMultiModal.complete` |
| Describe a web image | `load_image_urls` | `AnthropicMultiModal.complete` |
| Extract fields from an image | `SimpleDirectoryReader` | `MultiModalLLMCompletionProgram` with `AnthropicMultiModal` |